Structured outputs, a feature of the Claude Developer Platform, was announced by Anthropic on November 14, 2025. At launch it was offered in public beta for two models, Claude Sonnet 4.5 and Claude Opus 4.1. The same announcement described support for Claude Haiku 4.5 as coming soon. The feature makes API responses match the JSON schemas or tool definitions a developer specifies.